Needless calls to a support ticketing system and sluggish ticket routing are opposite symptoms that can share one cause in a scheduled Claude router. Fetching tickets too often might produce the wasted calls, while fetching them too rarely might produce the delay. The setting behind both is the pull frequency, and this trade-off belongs to pull-based integration, where code retrieves and routes tickets on a schedule.